Marta, a platform engineer at a logistics firm, inherited two shell scripts that call Claude Platform organization endpoints with curl. One hits `/v1/organizations/federation_issuers`, the other `/v1/organizations/federation_rules`. She wants both moved into the team's TypeScript admin tool and can't find matching method names at the top level of the client.

In the Anthropic TypeScript SDK, both endpoints belong to organization federation, a beta feature, so they sit under `client.beta.organization.federation`. That namespace holds two resources. `issuers` maps to `/v1/organizations/federation_issuers`, and `rules` maps to `/v1/organizations/federation_rules`. The URL joins the words with an underscore, while the SDK nests them as separate properties.

```ts
// GET /v1/organizations/federation_issuers
await client.beta.organization.federation.issuers.list({ ...params });
// GET /v1/organizations/federation_rules
await client.beta.organization.federation.rules.list({ ...params });
```

Here `client` is the SDK client and `params` stands for each request's parameters.